Dmitri, a hobbyist building a talking assistant for his workshop, gets a response object back from Claude and needs one plain string that he can print or hand to a speech engine.

A non-streaming Claude Messages API response, returned by `messages.create` in the Anthropic Python SDK, holds its content as blocks in `message.content`, each with a `type`. The Claude Cookbook's ElevenLabs voice assistant notebook keeps only the blocks whose type is `"text"` and joins their `text` values:

```python
message = anthropic_client.messages.create(
    model="claude-haiku-5-5",
    max_tokens=1000,
    output_config={"effort": "low"},
    messages=[{"role": "user", "content": transcription.text}],
)
print("".join(b.text for b in message.content if b.type == "text"))
```

Here `anthropic_client` is an `anthropic.Anthropic` client and `transcription.text` is the user's transcribed speech. In the notebook's sample run, this printed "Hello! It's nice to meet you. How can I help you today?"